A `GET` and a `DELETE` from Claude are treated alike by a Bundle credential that you add with the Claude Tag API (beta, Claude Enterprise organizations only), since any method qualifies. What the request does need is HTTPS on port 443, a host that the credential lists, and a path that fits one of its prefixes. The host comes from `allowed_hosts` and the path from `path_prefixes`. When `path_prefixes` is empty, which is also the result of sending JSON `null`, all paths match.